**How long is each lesson in the Claude Academy course for scientists?**

*Only have short gaps between experiments. Are these long lectures I have to sit through?*

No, the lessons are short. In AI Fluency for Scientists (beta), a lesson runs between 2 and 7 minutes, so one can fit into a brief break. Most of them are also hands-on: you do an exercise in Claude yourself. Lesson 19, for example, takes 5 minutes and has you ask Claude to build a decision model for a real choice you face at work. The full course is 40 lessons and adds up to about 3 hours.